**Planning a pipeline deadline. How long between submitting to Claude's Message Batches API and having everything processed?**

Plan around two numbers. Most batches sent to the Message Batches API (`POST /v1/messages/batches`, Claude's asynchronous, half-price way to run Messages API requests) complete within 1 hour. The maximum processing time is 24 hours. One hour is the typical case and not a guarantee, so a hard deadline should be built on the 24-hour figure. If a report must be ready at 9:00 on Friday, submit the batch before 9:00 on Thursday. Have the next stage wait for the batch's processing status to show that it has ended, rather than assuming that an hour was enough.